**Lab exercise: four controls to run before believing an eval score**

An experiment needs controls, and so does an eval of a prompt or model on the Claude API. Each exercise below tests the eval itself and leaves the model out of the question.

**1. Positive control.** Feed a case's reference solution to the grader. Every case should come with at least one gold answer that really passes. Start with cases where all variants score 0%, because such a case is more often broken than hard.

**2. Negative control.** Score a trivial baseline: a no-op, or a predictor that always returns the majority class. A result well above chance reveals annotation artifacts, meaning surface patterns such as question length, keywords or option order that predict the answer. The eval is then partly measuring those patterns.

**3. Label check.** Pick ten cases and derive the expected answers yourself, independently of the stored ones. Wrong labels set a ceiling on measurable accuracy that says nothing about the model. Run this check on borrowed benchmarks too, as meaningful label error is routine even in widely used ones.

**4. Contamination check.** Search for each expected answer, and for close paraphrases of it, in everything the model can see:

- the prompt
- few-shot examples
- the system message
- tool descriptions
- files the agent is able to read

Finding it there is label leakage. Look hardest at few-shot examples, which are often assembled by copying from the golden set (the cases with their expected answers).

**Write-up.** Record for each control what you ran and what you found. Exercises 1 and 3 can explain scores that are too low, and exercises 2 and 4 can explain scores that are too high.